The per-request media limit of the Claude API, which counts images or PDF pages, went up on March 13, 2026. Anthropic raised it from 100 to 600 for each request. The higher figure came with a condition: it applied when the request was using the 1M token context window.